`url_sources` is an optional setting of the `web_fetch` tool in the Anthropic Terraform provider's `anthropic_beta_bedrock_agent` resource, which defines a Managed Agents agent on Amazon Bedrock. Its full path is `tools.agent_toolset_20260401.configs.web_fetch.url_sources`. It controls which sources contribute URLs that `web_fetch` may fetch, and it holds three optional attributes: `client_tool_results`, `server_tool_results` and `user_input`. Omitting `url_sources` allows every source.

```terraform
url_sources = {
  client_tool_results = { all = {} }
  server_tool_results = { all = {} }
  user_input          = { all = {} }
}
```